The more sophisticated digital-native companies regard the agent layer, meaning where their AI agents are built, as "a separable choice" from their infrastructure. Justin Spratt made this observation about the customers of his company, Quantium, an AI and data analytics firm based in Australia. He granted that data produces value only once it reaches a model, but held that "interoperability between the hyperscalers is real." Hyperscalers are the large cloud providers. The remarks appear in Anthropic's customer Q&A on Quantium's use of Claude Enterprise.